# An annotated response from an MCP tool call

Suppose a Messages API request uses the MCP connector (beta) with the `mcp-client-2026-09-15` header, one server named `example-mcp`, and a toolset that hasn't been pinned. Three MCP-specific block types can show up in the response's `content`.

**The listing comes first.** When the API asks a server for its tools while producing the response, the response opens with an `mcp_tool_listing` block. Two servers asked means two such blocks. Each has `mcp_server_name` and a `tools` array of `name`, `description` and `input_schema` entries. The `mcp-client-2026-11-21` header produces these blocks too.

**The call.** An `mcp_tool_use` block records what Claude invoked:

```json
{
  "type": "mcp_tool_use",
  "id": "mcptoolu_014Q35RayjACSWkSj4X2yov1",
  "name": "echo",
  "server_name": "example-mcp",
  "input": { "param1": "value1", "param2": "value2" }
}
```

`name` is the tool, `server_name` is the MCP server that provides it, and `input` holds the arguments.

**The output.** An `mcp_tool_result` block points back to the call by repeating its `id` as `tool_use_id`:

```json
{
  "type": "mcp_tool_result",
  "tool_use_id": "mcptoolu_014Q35RayjACSWkSj4X2yov1",
  "is_error": false,
  "content": [{ "type": "text", "text": "Hello" }]
}
```

Its `content` array carries `text` blocks. It also carries `image` blocks when you get images from MCP tools, which takes `mcp-client-2026-11-21`.

**Finding a block.** Position is unreliable, since `content[0]` may be a listing. Select by `type`, as in this Python line, where `first` is the response:

```python
listing = next(block for block in first.content if block.type == "mcp_tool_listing")
```